Claude Desktop connected to Claude for Government is set up by the user's agency. The person using the app signs in with the work account they already have, and no separate Claude account is needed. On first launch, the route in is the Sign in with your organization option, which hands the sign-in over to the browser so the user can authenticate the way they always do at their agency.